**Show me a working Microsoft Foundry config for self-hosted Claude Managed Agents. One catch: someone named our deployment after their team.**

Here is the block, with the mapping that your deployment needs:

```yaml
inference:
  provider: foundry
  foundry:
    resource: my-resource
  model_id_overrides:
    claude-opus-5-6: team-a-opus
```

`resource` sits inside the nested `foundry:` block and holds your Foundry resource's name, which is the first part of the hostname `<resource>.services.ai.azure.com`.

The mapping matters because every request to Foundry names a deployment, and the server uses the model ID as that name. Without an override, an agent on `claude-opus-5-6` targets a deployment called `claude-opus-5-6`. The entry above sends those requests to `team-a-opus`, so substitute your deployment's real name. It must be a deployment of the same model.